**Porting Anthropic's full Linked billing refresh sample to our own HTTP client. Which timings have to carry over?**

Four numbers, shown here in the Python version (Linked billing is part of the Claude Platform OAuth beta):

```python
import httpx2  # comes with the Anthropic SDK

REFRESH_MARGIN_SECONDS = 600
REQUEST_TIMEOUT = httpx2.Timeout(10, connect=2)
SECOND_REQUEST_DEADLINE_SECONDS = 4
```

The sample refreshes when under 10 minutes remain on the access token, so call it for each customer more often than every 10 minutes. It allows 2 seconds to reach `auth.claude.com` and 10 seconds for an answer. A second request goes out only within 4 seconds of the first. That lets it arrive within the 30 seconds in which a replaced refresh token can be resent, and keeps it inside the 10-second wait, so a timed-out request is never repeated.